The owner of a pub-quiz service estimates costs by counting calls in his code: one call, one giant question pack, one charge. After he let the Python SDK finish long packs automatically, that estimate no longer described what the Claude API was billing.

He had added `BetaAutoResumeMiddleware`, the SDK helper for Resumable Messages, a beta feature that continues a paused response with a resumption token. The helper hides the extra requests well. It returns the output of all of them as one response, and its stream doesn't repeat output from before a pause, so his code needs no de-duplication.

Billing still follows the underlying requests: the API bills each one. A pack that paused twice means the first request plus two resuming requests. The `max_resumes` limit, set when the client is created, caps the resuming requests of each turn, though a pack that reaches it can be unfinished.